A controller notices that the sample quote her team uploaded shows the shop's hourly labor figure. She asks where that number will appear and who decides that it is correct.

Under the `onboarding` skill of the Claude for Manufacturing plugin, a rate found in a file follows Step 10. Claude is told to place it in the internal rates section of the approval draft, shown once, with the file name as its source. The skill's example is *"labor rate 71.00/hr, from Q-2026-0412 quote.xlsx"*. The rate is written as confirmed only on a yes, and it is recorded with the name of the person who said yes.

It is never restated anywhere else. Even the setup summary's line for that file gives no value and says only *"supplied commercial rates (see the approval draft)"*.